A university lab manager supports Claude Code on thirty workstations. Her course materials were checked on versions from 2.1.285 through 2.1.345, and she has been using a hand-written login script to warn students who fall outside that span.

Claude Code can enforce the span through managed settings, the settings an organization deploys. To block startup below 2.1.285, she puts `{ "requiredMinimumVersion": "2.1.285" }` in `managed-settings.json`. Pairing that floor with `requiredMaximumVersion`, the ceiling, enforces an allowed range:

```json
{
  "requiredMinimumVersion": "2.1.285",
  "requiredMaximumVersion": "2.1.345"
}
```

With both keys set, Claude Code exits at startup on a version older than 2.1.285 or newer than 2.1.345. Both keys require Claude Code v2.1.163 or later, and Claude Code ignores them without a warning in user, project or local settings files.